The JSON serializer in a knitting-pattern generator writes `null` for every unset property. Since a library upgrade turned that on, customized runs have ignored the house style instructions, and some fail to start.

Claude Managed Agents (beta) treats a missing field and a null field differently inside an `agent_with_overrides` object, the form of `agent` that adjusts configuration for one session. An omitted field keeps the value from the referenced agent version. `null`, or an empty array for list fields, asks for the field to be cleared.

- `system` and `skills` always clear.
- `model` never clears; `null` returns a 400 `agent_model_required` error.
- `tools` returns a 400 error if the session's effective `skills` is non-empty, since skills require the `read` tool.
- `mcp_servers` returns a 400 error while effective `tools` holds an `mcp_toolset` referencing one of the agent's servers.

Configure the serializer to drop unset properties so they are inherited.